**Q: I'm building with the TypeScript Claude Agent SDK and the types are tripping me up. How do I get at the file path in a hook so I can block writes to `/etc`?**

Type the callback as `HookCallback`, cast `input` to `PreToolUseHookInput`, and cast `tool_input` to `Record<string, unknown>` before reading `file_path`:

```typescript
const blockEtcWrites: HookCallback = async (input, toolUseID, { signal }) => {
  const preInput = input as PreToolUseHookInput;
  const toolInput = preInput.tool_input as Record<string, unknown>;
  const filePath = toolInput?.file_path as string;

  if (filePath?.startsWith("/etc")) {
    return {
      systemMessage: "Remember: system directories like /etc are protected.",
      hookSpecificOutput: {
        hookEventName: preInput.hook_event_name,
        permissionDecision: "deny",
        permissionDecisionReason: "Writing to /etc is not allowed"
      }
    };
  }
  return {};
};
```

The `"deny"` decision stops the call, while `{}` expresses no decision. Register the callback under `PreToolUse`, which runs before a tool call, in your options' `hooks` field.